**Troubleshooting: prompt caching isn't working in a Claude API loop**

*Symptom.* An application calls the Claude API repeatedly in a loop, and prompt caching doesn't appear to take effect. You may also suspect that the code changes earlier turns of the conversation.

*Diagnosis.* Read the loop and answer two questions.

1. Is a cache breakpoint set? A breakpoint is the marker in a request that prompt caching uses, so confirm that the requests carry one.
2. Does anything modify what was already sent? Look for code that edits, trims or reorders earlier messages, the `system` value or the `tools` list between one call and the next.

Logs help here too. Cache reads above zero are one sign that caching is operating.

*If nothing modifies earlier content.* Record that as the finding. Ruling out this cause is a useful result.

*If something does.* Note where in the code it happens. The `/claude-api` skill has a subcommand made for this case, `/claude-api preserved-thinking-migration`, which addresses code that changes earlier messages, `system` or `tools` between calls.

*A related trap.* While you are reading the loop, you may be tempted to shorten or tidy the prompt to gain speed. Such an edit counts only as a proposal. It becomes a win after two things are shown on this workload: the project's eval, its test of output quality, confirms that quality held, and a measurement confirms that the wait fell. Caching changes face the same test. Time the current setup beside the change within one run, since latency varies with traffic load and time of day.